**Secret token** and **Signing token** are the two GitLab fields that claude.ai's **Finish webhook setup in GitLab** dialog can name for the webhook token. The dialog appears while syncing an organization's plugin marketplace from GitLab (GitLab configurations are in public beta) when the access token can't create the webhook. If it names **Secret token**, paste Claude's token into **Secret token** in GitLab. If it names **Signing token**, select **Generate signing token** in GitLab, then replace the generated value with the token from Claude.